The timelines in the MCP contributor ladder of SEP-2148 (created 2026-01-15) are minimum contribution periods, not guarantees of advancement. They protect the Model Context Protocol project from rapid privilege escalation and keep a high bar of demonstrated commitment. Advancement is discretionary and may take longer in practice. The only guarantee is that it will not happen on a shorter timescale than documented, and an exception requires explicit Core Maintainer approval with a documented rationale.